Credentials stay with the command-line process even when a Claude Managed Agents session is displayed in a browser. Anthropic's `ant` CLI achieves this by hosting the Console's session viewer itself on `127.0.0.1`: the page sends its requests to `ant` alone, and `ant` calls the API. A URL is printed, the browser opens unless `--no-browser` is given, and Ctrl+C shuts the server down. The mode is selected like this:

```sh
ant beta:sessions connect sesn_011CZkZAtmR3yMPDzynEDxu7 --web
```